More Claude API capacity can be requested in two ways, whether the constraint is a rate limit or the monthly spend cap (the most an organization can spend on the API in a calendar month). For an urgent need, contact Anthropic support at support.claude.com, which is able to raise limits. The self-serve path is in the Claude Console: open platform.claude.com/spending/rate-limits, the Rate limits page, and use **Request tier increase**. On Claude Platform on AWS, the equivalent button reads **Request higher limits**.